**I always figured Opus was the most expensive Claude tier. What's this Fable model?**

In the current lineup, Claude Fable 5.2 carries the highest price: $8 per million input tokens and $40 per million output tokens. That is twice the $4 / $20 of Claude Opus 5.6.

Claude Fable 5.2 has a 1M-token context window and a 128K-token max output on the synchronous Messages API. Its thinking is adaptive and always on, meaning Claude Fable 5.2 decides how much to think, steered by the effort parameter. Effort defaults to `high` on the Claude API. The reliable knowledge cutoff, the date through which its knowledge is most extensive and reliable, is June 2026.